An IT trainer, Malik, printed one list of Claude Code key combinations for a workshop. Half the room works in a standalone terminal and the other half inside an IDE, and within ten minutes two attendees report that the handout doesn't quite match what they see.

Some mismatch is normal, because Claude Code's keyboard shortcuts vary slightly by terminal and IDE. A printed list is a reasonable start for keys such as Shift + Tab, which cycles the permission mode, or Esc, which interrupts a response, but each environment has its own exact set. Malik tells everyone to start a session by running `claude` and then press `?`. Claude Code shows the shortcuts for that person's current terminal or IDE. Anyone who later moves to a different terminal or editor can press `?` again there.